The Shipt plugin, according to its Claude marketplace listing, helps users with four parts of grocery shopping through Claude. It helps them find available grocery retailers, browse products, and build and edit a private cart. The fourth part is checkout, which the listing says users continue in the Shipt shopping experience.